# The exception family of the Anthropic C# SDK

Every exception that the Anthropic SDK for C# throws on its own behalf descends from one base type, `AnthropicException`, in the namespace `Anthropic.Exceptions`. A caller can therefore catch the whole family with a single clause.

One branch covers errors reported by the service. `AnthropicServiceException` carries the parsed `ErrorType`, such as `InvalidRequestError`, `RateLimitError` or `OverloadedError`, when the body names one. Its non-2xx form, `AnthropicApiException`, adds `StatusCode` and `ResponseBody`.

`AnthropicExceptionFactory` selects the concrete subclass from the HTTP status. Six are specific: `AnthropicBadRequestException`, `AnthropicUnauthorizedException`, `AnthropicForbiddenException`, `AnthropicNotFoundException`, `AnthropicUnprocessableEntityException` and `AnthropicRateLimitException`. When none of them matches, the factory uses `Anthropic4xxException` or `Anthropic5xxException`, and failing that, `AnthropicUnexpectedStatusCodeException`.

A stream can also fail after it has begun successfully. An `error` event that arrives inside an otherwise successful stream becomes `AnthropicSseException`. Transport failures have a separate type, `AnthropicIOException`, which wraps the `HttpRequestException` and which the client counts as retryable.

This program handles non-2xx responses first and the rest of the family second:

```csharp
using System;
using Anthropic;
using Anthropic.Exceptions;
using Anthropic.Models.Messages;

AnthropicClient client = new();

MessageCreateParams parameters = new()
{
    MaxTokens = 1024,
    Messages = [new UserMessageParam("Hello, Claude")],
    Model = Model.ClaudeOpus5_6,
};

try
{
    var message = await client.Messages.Create(parameters);
    Console.WriteLine(message);
}
catch (AnthropicApiException e)
{
    Console.WriteLine(e.StatusCode);
    Console.WriteLine(e.ResponseBody);
}
catch (AnthropicException e)
{
    Console.WriteLine(e);
}
```